A controller at a retail group is asked by her junior staff whether they may use Claude to look up treasury figures. Her hesitation is practical: in their treasury system each person sees only what their role allows, and activity is recorded, and she wonders whether asking through an assistant would sidestep either arrangement. The team uses Atlar, a treasury platform, and the Atlar listing in the Claude marketplace addresses both points. According to that listing, the Atlar connector lets Claude query live Atlar data "with the same role-based permissions and audit trail as inside Atlar itself." Role-based permissions means access is tied to a user's role, and the audit trail is the record of activity. By the listing's account, both carry over to queries made from Claude.